**We lost the `whsec_` secret for our Anthropic organization webhook. Can I get a new one without recreating the endpoint?**

Yes, the Admin API can replace it (organization webhooks are in beta on the Claude API):

```
POST /v1/organizations/webhooks/{webhook_endpoint_id}/regenerate_signing_secret
anthropic-beta: webhooks-2026-10-07
```

The response includes the new `signing_secret`; store it securely, because only create and replace responses return it. The previous secret stops working immediately. Every delivery after that point is signed with the new secret, and that includes retries of events that were first attempted before the change. Have your receiver ready to take the new value right away so signature verification keeps passing.